The `cocounsel-legal:deep-research` skill in the CoCounsel Legal plugin lists categories of request that Westlaw Deep Research does not fit, such as drafting legal documents or analytics requests. For a request in one of those categories, it tells Claude to briefly explain that the skill isn't the right fit and point the user to the suggested alternative. After suggesting an alternative, Claude is not to use the Deep Research skill further for that task.